**How the desktop app links to the user's browser**

The link between Claude Desktop on third-party (3P) and a user's Google Chrome or Microsoft Edge forms automatically once both sides use one work account. A user who signs in to Claude Desktop with a work account, as in organizations that the Enterprise Admin Console manages, enters that same account in the browser extension, Claude in Chrome. From then on, that browser is available to Claude in the user's tasks and Code sessions.